**Q: Jotform App Builder connector: creation only, right? No editing apps I already have?**

That's mistaken. Creating apps is one of four kinds of task that the Claude marketplace listing for Jotform App Builder sets out for the connector:

1. Creating apps with natural language.
2. Customizing existing apps.
3. Managing users, data and workflows.
4. Configuring and publishing apps.

Editing an app you already have falls under the second kind. The sample prompts for the third and fourth kinds also work on existing apps, since both begin with "Update my" followed by an app's name: 'Customer Portal' in one and 'Event App' in the other. Only the prompt for the first kind asks for a brand-new app.